**Q: I keep seeing "AdWhispr Ads" in the Claude marketplace. What is it, in plain terms?**

AdWhispr Ads is a plugin listed in the Claude marketplace that gives Claude two abilities: competitor ad intelligence and campaign execution. On the intelligence side, it researches any brand's live Facebook and TikTok ads and finds your real competitors. On the execution side, it launches advertising campaigns on Google, TikTok, and Meta from the chat itself. The platform lists are not identical: Facebook and TikTok are named for researching live ads, while Google, TikTok, and Meta are named for launching campaigns.